An Enterprise organization can lose access to the new unified Claude experience even after enabling it, because of a later change to its encryption setup. Having Chat and Cowork unified switched on first doesn't protect it: the combined chat and Cowork experience stops being available once the organization turns on customer-managed encryption keys, known as CMEK. A later release is planned to add support for that configuration.